Empty tool input in a streamed Claude API response, read through the PHP SDK, is what results when the input wasn't valid JSON. An application such as a stock-level checker should therefore validate the input before executing its tool. This applies to requests that pass `tools: $tools` to `$client->messages->createStream()` (named parameters need v0.5.0+) and take the parsed tool input from the message that `MessageAccumulator` builds.

```php
$message = $accumulator->message();
// validate the parsed tool input in $message before running the tool
```